**Questions and answers: reading data-consolidate output in Claude for Manufacturing**

*Which integrity flags might appear on a row?*
The data-consolidate skill, which joins plant systems into one dataset, names eight. For line quantities there are `sign_convention` and `mixed_sign`. For downtime there are `end_before_start` and `duration_mismatch`. For nonconformance reports (NCRs) there are `ncr_part_differs` and `ncr_dated_before_wo`. The remaining two, usable on any tab, are `future_timestamp` and `units_conflict`.

*Why is an NCR shown with two part numbers?*
That is `ncr_part_differs`, a check on the `ncrs` tab. The part written on the NCR is not the one the ERP holds for the production work order the NCR cites. Both are displayed, and the NCR's part label is not relied on for same-part history.

*And with two dates?*
That is `ncr_dated_before_wo`: the NCR carries a date earlier than the first output recorded for the cited work order. The two dates are shown, and the defect is not dated from the NCR.

*Will the output say "work order" if the plant says "traveler"?*
The skill directs Claude to use the plant's own words in every output. The `onboarding` skill captures them, for join keys (job, work order, traveler) and for organizational units (cell, line, work center), and data-consolidate reads them from the site's `Vocabulary` line in the `## Plant context` block.

*What if no profile has been set up?*
Canonical names are used and identified as canonical rather than the plant's own. The question about vocabulary is asked once per session and is not repeated with each output.